**Can I start out sending a product photo to Claude by URL and move to base64 later, once someone actually edits the photo? Our catalog team swaps images without warning.**

Make that decision before the conversation begins. With Claude models that have preserved thinking, such as Claude Sonnet 5.5, the Claude API compares the bytes it fetched for a file sent by URL. A photo that the catalog team replaces yields different bytes, and a change to an earlier message can invalidate the thinking after it, fail the prefix check and bring a 400 error. For content that can change behind its link, send a `file_id` or base64 data, and do so from the very first request. URLs suit files whose content stays fixed, even when their signed links need renewing.